**Q: I'm new to month-end close. We received a vendor's work in the month, but no invoice has arrived. How does Anthropic's finance plugin say to book that?**

That situation calls for an accounts payable accrual. The journal-entry-prep skill in Anthropic's Finance & Accounting plugin (GitHub repository anthropics/knowledge-work-plugins) describes this accrual as recording goods or services received but not yet invoiced at period end. The typical entry has two sides:

- Debit: an expense account, or capitalize the cost if it is asset-qualifying
- Credit: accrued liabilities

Whichever way the debit goes, the credit lands in accrued liabilities. The skill states that it does not give financial advice, so a qualified financial professional should review the entry before it is posted.